**Growing history and growing cost in a Managed Agents session**

As a conversation with an agent lengthens, two pressures build. The history approaches the limit of what fits in context, and earlier tokens recur as the interaction goes on. Claude Managed Agents handles both within the session, which is the running instance of an agent inside an environment.

The first mechanism is *context compaction*. When the session approaches maximum context, the API automatically condenses the session's history, and the interaction keeps going.

The second is *prompt caching*. Repeated historical tokens are cached, which cuts processing time and reduces cost. What a cache read costs depends on the model, so a rate seen for one model should not be assumed for another.

Consumption is recorded on the session object, in the `usage` field. Its values are cumulative, and it has four parts:

- token counts;
- `server_tool_use`, the number of web search and web fetch requests;
- `list_cost`, the consumption priced at public list rates;
- `active_seconds`, the time with at least one thread running, where overlap between concurrent threads counts once.

`list_cost` needs care when displayed. It arrives as `{amount, currency}`, and `amount` is an integer written as a string in minor units, that is, cents. An amount of `"40"` is 40 cents, so code that prints it as dollars without dividing by 100 overstates the cost a hundredfold.

Because `usage` accumulates, the cost of one stretch of work is the difference between two readings. If `list_cost.amount` reads `"40"` before a task and `"95"` after it, the task consumed 55 cents at list rates.